Listing plugin marketplaces with the Anthropic Terraform provider involves no argument that the schema requires. Five optional settings shape the request: extra beta header values (`betas`), a limit on the number fetched (`max_items`), the organization to read (`organization_id`), the kind of owner (`owner_type`) and the origin of the Plugins (`source`). One condition applies to keys that have no organization of their own, which must supply `organization_id` every time. These five make up the full argument list of the `anthropic_beta_plugin_marketplaces` data source.